Order matters when starting work in Claude Managed Agents (beta): a session can only be created for an agent that has been made beforehand. The session points at that existing agent, which holds the model, system prompt and tool settings. Java code provisioning things programmatically therefore makes the agent before calling `client.beta().sessions().create`, and the Anthropic Java SDK method for that opening step is `client.beta().agents().create()`.